**If we split into several workspaces, does each get its own 10 MCP tunnels? And why is my tunnel missing from the picker?**

Adding workspaces doesn't add tunnel capacity. On Claude Platform, the cap of 10 active MCP tunnels applies to the whole organization, so all workspaces share it.

Visibility works differently. Each tunnel is created in a workspace, and both the **MCP tunnels** list in the Claude Console and the MCP server picker for Claude Managed Agents show only the current workspace's tunnels. If yours is missing, check whether you're in the workspace where it was created. It also means the list on screen may not show every tunnel counting toward the organization's 10.